A commit that reaches the release automation's branch outside the release flow breaks the sync in Anthropic's Ruby SDK repository. That branch is `next`, and the CLAUDE.md guide of anthropic-sdk-ruby rules out both pushes to it and pull requests against it. Contributions go to the default branch instead, `main` on the public repo. If a PR displays unrelated "changed" files, a stale base can produce that, which is why the guide asks for a rebase onto the current default branch ahead of review.